To validate the signed JSON Web Tokens (JWT-SVIDs) that SPIFFE workloads present for Claude API access, Anthropic's Workload Identity Federation needs the issuer's signing keys. One way to provide them is to run an OIDC discovery endpoint at a public HTTPS address and let Anthropic read the discovery document there, which is `discovery` mode. The other way is to export the JSON Web Key Set (JWKS) yourself and register it with Anthropic directly, which is `inline` mode.